**Rust + Claude + OpenTelemetry: feature flag name?**

*Setting up `Cargo.toml` for a service that needs spans around its Claude requests.*

The Cargo feature is `opentelemetry-0_33`. Enable it when you add the Anthropic Rust SDK, whose crate is `anthropic`:

```bash
cargo add anthropic --features opentelemetry-0_33
```

Type the name exactly, with a hyphen after `opentelemetry` and an underscore between `0` and `33`. The version in that name matters for a second reason: if the service doesn't use the OpenTelemetry SDK yet and you add the OpenTelemetry crates, their version has to match it, which means 0.33 for this feature. With tracing set up, the Anthropic SDK can emit a span for each request that it sends, and your application's OpenTelemetry exporter delivers those spans to your observability platform.